`text` and `server_tool_use` are two of the block types in a Claude API response that uses the code execution tool, the server-side tool that runs code in a sandboxed container. A `text` block holds Claude's explanation. A `server_tool_use` block shows what Claude is doing with the tool. The response interleaves text with tool blocks, so code that reads it should look at each block's type as it walks through them.